**Zoom webhook secret: where from, and which env var in the Zoom plugin example?**

It comes from your Zoom app's Feature page. The Express.js webhook server example in the Zoom plugin, part of Anthropic's knowledge-work-plugins repository, reads that webhook secret token from the environment variable `ZOOM_WEBHOOK_SECRET` and stores it in the constant `WEBHOOK_SECRET_TOKEN`:

```javascript
// Zoom webhook secret token (from your app's Feature page)
const WEBHOOK_SECRET_TOKEN = process.env.ZOOM_WEBHOOK_SECRET;
```

The variable and the constant have different names, so set `ZOOM_WEBHOOK_SECRET` in the environment. The example then uses `WEBHOOK_SECRET_TOKEN` as the HMAC-SHA256 key in two places: answering Zoom's URL validation request and verifying the signature on incoming events.